A Claude Enterprise member running Claude Code v2.1.196, v2.1.197, or v2.1.198 finds no picker row for their account type's usual default family once an admin sets an organization default from another model family. From v2.1.199 onward, that family has its own row again, so the member can move to it for a session. The row is part of the `/model` picker.